**When the Ruby client looks outside its arguments for a credential**

Passing one credential ends the matter: the Ruby client for Claude API version `2026-10-21` uses it and never falls back to the environment or a profile on disk. Passing none starts a search that takes the first match, skipping a key or token variable that is empty. That skip is new for an empty key, which formerly masked the later sources. `Anthropic::Client.new` checks, in order, `ANTHROPIC_API_KEY`, `ANTHROPIC_AUTH_TOKEN`, `ANTHROPIC_PROFILE`, the workload identity federation variables, and the active profile on disk. These rules don't govern the platform clients.